# Decision guide: plugin order and claude.ai connectors for Claude Code administrators

**Your plugin's mods should run after everything users install.** Choose `appendPlugins`, which runs the listed managed plugins' mods last, in list order. Its counterpart, `prependPlugins`, runs them first and wins when an id is named in both. Each key is unset by default and holds an array of `plugin-name@marketplace-name` strings. In managed settings, an id is skipped if its plugin doesn't count as your organization's.

**You are choosing a file for those two keys.** Managed settings are read. Project settings, local settings, and a `--settings` file are ignored. User settings count only when two conditions hold together: the machine has no managed settings or `managed-mcp.json` file, and the session's credential isn't a Team or Enterprise `/login`.

**You deploy `managed-mcp.json` and want it to have exclusive control of MCP servers.** Leave `allowAllClaudeAiMcps` at its default of `false`. The claude.ai connectors that Claude Code fetches itself are suppressed, and users have no way to turn them back on.

**You deploy `managed-mcp.json` and also want those connectors.** Set the managed-only key:

```json
{
  "allowAllClaudeAiMcps": true
}
```

**You want only some of the connectors.** Keep the key on and rely on `allowedMcpServers` and `deniedMcpServers`, which continue to apply to the connectors it loads.

**Your users work in cloud sessions on a self-hosted runner.** If the session's host carries a `managed-mcp.json`, connectors delivered to that session remain suppressed even with the key set to `true`.